You want to move your Claude Desktop data to a new computer on Claude for Government, but the old computer offers no way to save the zip file. Start by bringing Claude Desktop up to date. After that, go to your administrator, since the move has to be allowed by your organization. The control you're missing is the **Export** button, which belongs on the **Import & export** page in **Settings**.